Getting edits to land in the right file begins with what the request says. A developer who writes only "Can you fix my code?" leaves both the file and the problem unstated. Writing "There's a syntax error in my primes.py file that prevents it from running. Can you fix it?" supplies the file name, the kind of bug and its symptom. For the Claude API's text editor tool (`str_replace_based_edit_tool`), which lets Claude view and modify text files, this specificity is the practice of providing clear context.